# Growing a Managed Agents definition in four stages (TypeScript)

An agent in Claude Managed Agents is the reusable configuration that sessions reference by ID. These stages add one capability at a time to a release-notes writer.

**Stage 1: the required pair.** Supply `name` and `model`; every other field is optional.

```ts
const agent = await client.beta.agents.create({
  name: "Release Notes Writer",
  model: "claude-opus-5-6",
});
```

**Stage 2: tune the model if needed.** A bare model ID string is sufficient until you want to set `speed`, `effort` or `inference_geo`. At that point, replace the string with an object that holds the ID under `id`, with those keys beside it.

**Stage 3: add tools.** One `tools` array holds all three kinds: the pre-built Claude Agent tools (`agent_toolset_20260401`), MCP tools (`mcp_toolset`) and custom client-side tools.

```ts
const agent = await client.beta.agents.create({
  name: "Release Notes Writer",
  model: "claude-opus-5-6",
  system: "You draft release notes from a repository's recent changes.",
  tools: [
    {
      type: "agent_toolset_20260401",
      default_config: { permission_policy: { type: "auto" } },
    },
  ],
});
```

Reaching a third-party service such as GitHub involves two fields. The server connection is declared in `mcp_servers`, and the `mcp_toolset` entry goes in `tools`.

**Stage 4: allow delegation.** Add a `multiagent` object of type `multiagent_20261001`. Within it, `subagents: {type: "enabled", predefined_agents: [...]}` is the roster of agents that this agent may hand work to. The `workflows: {type: "enabled"}` part governs dynamic workflows. They are on unless you disable them, and runs call for an added line in the system prompt.